Every open script on a thread can end at once, the next time that thread runs, in a Claude Managed Agents (beta) session with async tools. Scripts that wait on you get no exemption here. The server does this after an `exhausted` error from outside a model request hit the thread during a restart, either once the last waiting call was answered or while the server resumed work on a `running` thread. The error arrives as a `session.error` event whose `retry_status` has the type `exhausted`, and the idle event that follows it has `retries_exhausted`.